The maintainer of a tabletop campaign generator is listing technical debt. The tool runs on Sonnet 4.6 and gives Claude a fixed token allowance for reasoning through `budget_tokens`. The question is whether that line belongs on the list.

It does. On Opus 4.6 and Sonnet 4.6, the Claude API treats `budget_tokens` as deprecated rather than removed, and adaptive thinking, which needs no budget figure, is the mode to use. The status is stricter on newer models: Opus 4.7 and later and Sonnet 5 and later have removed the parameter and answer it with a 400. Switching now, while still on Sonnet 4.6, is a small change in TypeScript:

```typescript
const response = await client.messages.create({
  model: MODEL_ID, // Sonnet 4.6 or Opus 4.6
  max_tokens: 16000,
  thinking: { type: "adaptive" },
  messages: [{ role: "user", content: "Outline a three-session heist campaign." }],
});
```